**Cancel a Message Batch on Claude Platform on AWS**

On Claude Platform on AWS, the beta Cancel a Message Batch endpoint is reached at the host `aws-external-anthropic.$AWS_REGION.api.aws`, and curl signs the request with AWS SigV4:

```bash
curl https://aws-external-anthropic.$AWS_REGION.api.aws/v1/messages/batches/$MESSAGE_BATCH_ID/cancel \
    -X POST \
    -H 'anthropic-version: 2026-10-21' \
    --aws-sigv4 "aws:amz:$AWS_REGION:aws-external-anthropic" \
    --user "$AWS_ACCESS_KEY_ID:$AWS_SECRET_ACCESS_KEY" \
    -H "x-amz-security-token: $AWS_SESSION_TOKEN" \
    -H "anthropic-workspace-id: $ANTHROPIC_AWS_WORKSPACE_ID"
```

`--user` passes the AWS access key ID and secret access key. The session token goes in `x-amz-security-token`, the workspace ID in `anthropic-workspace-id`, and the batch's ID in the path.